It is late in a support shift, and an operations technician at a Claude Enterprise organization needs to see one group's details from a terminal. Writing a program for a single lookup would take longer than the question deserves.

A curl call to the Claude API's Get RBAC Group endpoint answers it. He sets two shell variables, `RBAC_GROUP_ID` for the ID of the RBAC Group and `ANTHROPIC_API_KEY` for the API key, then runs:

```bash
curl https://api.anthropic.com/v1/organizations/rbac_groups/$RBAC_GROUP_ID \
    -H 'anthropic-version: 2026-10-21' \
    -H "Authorization: Bearer $ANTHROPIC_API_KEY"
```

The group ID sits in the URL path, the first header gives the version, and the second carries the key. A successful 200 response is JSON describing the group. The RBAC Groups API behind this command is available only to Claude Enterprise organizations.